A mobile developer wants a crash report from her Downloads folder sent to the team's bug-tracking connector, and she has been copying such files into her project first. She doesn't need to. In Claude Desktop on 3P 19.56994.0 or later, Claude in a Code session on the device can send a managed MCP server a file from outside the session's folders, with `mcpFileUploadsEnabled` set to `true`.

Claude asks the user about each such file. The exception is bypass permissions mode, where it doesn't ask about each one.

An administrator who doesn't want these files to leave sets this key in the managed configuration:

```json
{ "blockReadsOutsideWorkingDirectories": true }
```

With the key set to `true`, Claude can't send files from outside the session's folders.